A C# developer who looks for an effort setting directly on a Claude API request will not find one at the top level. The setting sits one level down, inside an `OutputConfig` object. No wrapper or cast is needed around the enum value: the SDK type `ApiEnum<string, Effort>` converts implicitly from `Effort`, so writing `Effort.High` is enough.

```csharp
var response = await client.Messages.Create(new MessageCreateParams {
    Model = "claude-opus-5-6",
    MaxTokens = 16000,
    OutputConfig = new OutputConfig { Effort = Effort.High },
    Messages = [new UserMessageParam { Content = "Hello" }],
});
```